The plugin directory of a Claude Code mod, the folder that holds its manifest and hooks module, is itself something you can share. When the audience is just a few people, send them that directory as it is, or pack it into a `.zip` and send the archive. Neither option requires you to set up a marketplace.